**Settings files created mid-session in Claude Code**

A settings file that you create while a Claude Code session is running gets loaded on one condition: the folder holding it existed when the session started. The project's `.claude/` folder is exempt from that condition. Claude Code loads a settings file there even when you create the folder itself during the same session, so a new `.claude/settings.json` or `.claude/settings.local.json` in the project is picked up either way.